# Comparison: the `field` property in External Storage error details

Errors from the Claude API's beta External Storage feature, which registers buckets in an organization's own cloud account, each have a details object containing an `error_code`. Four of these objects also define a `field` string, and it does not mean the same thing in all of them.

| Details object | `error_code` | What `field` names | Type |
|---|---|---|---|
| `BetaStorageCapacityReachedErrorDetails` | `storage_capacity_reached` | The request field at fault | `string` |
| `BetaStorageNotAttachableErrorDetails` | `storage_not_attachable` | The request field at fault | `string` |
| `BetaStorageVerificationFailedErrorDetails` | `storage_verification_failed` | The request field at fault | `optional string or null` |
| `BetaStorageChangedConcurrentlyErrorDetails` | `storage_changed_concurrently` | The storage setting that changed | `string` |

With `storage_capacity_reached` (HTTP 400), the underlying cause is that Anthropic currently has no room for the storage, so the step to take is contacting your Anthropic account team.

For `storage_not_attachable` (HTTP 400), `field` identifies the setting that the storage can't be attached to, and the error's `message` supplies the reason.

Verification failures are the only case in which `field` may be absent or null. It is sent when the refused request is a Workspace's create or update. The same object has a `failed_checks` array of `BetaExternalStorageFailedCheck`, with an entry for every check that failed.

The concurrency error (HTTP 409) uses `field` differently. It points to a storage setting that another request changed while this one was running, and this request left that setting as it is.